**Why a freshly deployed Claude Gateway on Cloud Run has no public URL**

An operator who applies the example Terraform for Claude Gateway on Cloud Run without changing the ingress gets a service that is not exposed publicly. Access comes from within the VPC, or over private-access networking that someone builds outside the module. The setting behind this behavior is the module's default, `ingress = "INGRESS_TRAFFIC_INTERNAL_ONLY"`. The Terraform files are kept in the anthropics/claude-code GitHub repository under `examples/gateway/gcp/terraform`.